**Q: I figured upgrading from Claude Mythos 5.1 to 5.2 on Bedrock would be a one-line change. We vary effort within a conversation. Anything to watch?**

Yes, the two versions sit on different Bedrock offerings for that feature. Per-message effort, the beta that changes the level with an effort-only `system` message, is listed for Claude Mythos 5.1 on Amazon Bedrock and for Claude Mythos 5.2 on Amazon Bedrock (`bedrock-runtime`). Neither version appears on both lists.

Moving to Claude Mythos 5.2 therefore means using `bedrock-runtime`, the InvokeModel API, where `mid-conversation-output-config-2026-07-01` belongs in the request body's `anthropic_beta` array instead of a header.

Both Mythos versions are supported together on the Claude API, Google Cloud (Anthropic managed and Google managed) and Microsoft Foundry (hosted on Anthropic). Claude Platform on AWS and Microsoft Foundry (hosted on Azure) list neither one.